A platform engineer at an online grocery service brings up environments on Kubernetes with scripted installs. She wants Claude to reach private order-lookup tools in each one and dislikes the idea of a manual web step before every rollout.

MCP tunnels on Claude Platform, in research preview on the Claude API, connect a workspace to private Model Context Protocol (MCP) servers, and the tunnel itself can come into being in three ways. Someone can create it in the Claude Console. It can be created through the API. Or the Helm chart's setup hook can create one during install. For the grocery service, the third route matches the existing workflow, since tunnel creation happens as part of installing the chart. The API route also suits scripting, while the Console remains available when she wants to create a tunnel by hand.